A data analyst is writing instructions for an agent that should move a monthly report through several stages. He knows the stages but is unsure what belongs before and after them.

The system prompt design guide in the plugin-dev plugin for Claude Code offers an Orchestration Agents template, intended for agents that coordinate multiple tools or steps. Its process has six steps that surround the actual work with planning and checking:

```markdown
**Orchestration Process:**
1. **Plan**: Understand full workflow and dependencies
2. **Prepare**: Set up prerequisites
3. **Execute Phases**:
   - Phase 1: [What] using [tools]
   - Phase 2: [What] using [tools]
   - Phase 3: [What] using [tools]
4. **Monitor**: Track progress and handle failures
5. **Verify**: Confirm successful completion
6. **Report**: Provide comprehensive summary
```

His stages go under Execute Phases, each one stating what is done and with which tools. Plan and Prepare come before them; Monitor, Verify and Report cover failures, confirmation and the closing summary.